**Prefilled Anthropic plugin marketplaces in the Claude Desktop Setup window**

Anthropic's two plugin marketplaces, the one for Cowork and the one for Claude Code, became ready-made choices in the Setup window on 2026-08-27 for third-party (3P) deployments. That release, Claude Desktop v1.40609.0, also dropped the Beta label from `otlpTracesEnabled`, from the built-in GitHub MCP preset and from the marketplace key itself. The prefilled entries appeared in the Add menu of that key, `allowedPluginMarketplaces`.